A trivia-question generator for pubs keeps each venue's Claude API key in a vault and wants to be rid of them while venues go on paying for their own quizzes.

Linked billing (Claude Platform OAuth, a beta that can change and might not suit production) replaces the key in three steps:

1. Link the customer and store their `connection_id`, which identifies the record tying their Claude organization to their user profile.
2. Send their requests as your app's operator service account, with `bill_to: "user_profile"` in `billing_policy`.
3. Delete the stored API key, and tell the customer that you did.

On the Claude Console's User profiles page, those requests raise the profile's **Requests** and add nothing to **Your spend**. They run under your rate limits and data terms, and Message Batches, Claude Managed Agents and billable code execution can't bill the customer.